Every Monday, the head of a small data team finds his analysts buried under questions from colleagues in other departments, with little time left for deeper work. He wants evidence that a comparable team has won hours back. Anthropic's guide "Claude for the financial industry" describes IG Group, a global online trading and financial services firm, among its real-world examples of financial firms working with Claude. The guide says IG Group has streamlined internal processes across teams. It gives one specific figure: the analytics function alone is saving 70 hours a week on AI-assisted analytics and query handling. The word "alone" matters for his comparison, since the 70 hours belong to one function at IG Group and are not a company-wide total.